**Q: In which session states does `client.beta.sessions.events.send()` refuse new work? Claude Managed Agents, beta.**

In two. The first is when a call is waiting on your client (`stop_reason: requires_action`). The second is when the session is paused at its budget (`budget_reached`). Both restrict you to settle events, which are `user.tool_confirmation`, `user.tool_result`, `user.custom_tool_result` and `user.interrupt`; a `user.message` is answered with a 400. Async tools relax the first case: a session waiting on you usually takes a `user.message` as well.

Outside those two states you can call `client.beta.sessions.events.send()` at any time. There is no status to wait for, because the server queues user events and works through them in order, even when the agent is still busy with an earlier request.